### We confirm every custom tool call, just in case. Necessary?

**From a team lead:** Our Claude Managed Agents client (TypeScript SDK) sends a `user.tool_confirmation` ahead of each custom tool result, whatever the event says. Can some of those be dropped?

**Expert:** Drop them for calls whose `evaluated_permission` is `"allow"`. That field on the `agent.custom_tool_use` event says the call is already permitted, so the client runs the tool and replies with the result directly. `callTool` stands for your own dispatcher:

```typescript
await client.beta.sessions.events.send(session.id, {
  events: [{
    type: "user.custom_tool_result",
    custom_tool_use_id: event.id,
    content: [{ type: "text", text: await callTool(event.name, event.input) }],
  }],
});
```

Confirmations belong to `"ask"` calls, where they should reflect a real decision by a person or by your own rule. Denied calls get no reply from the client.